Aiko, a sales representative, reads her morning summary between customer calls. A line such as "new reply in a thread" is useless to her, since she would have to open the thread just to learn whether it deserves attention.

The digest skill in the Enterprise Search plugin, part of Anthropic's anthropics/knowledge-work-plugins repository, sets a standard for this. When Claude compiles a digest of recent activity from connected tools, the skill says each item should include enough context that the user can decide whether to dig deeper without clicking through to the original.

One line from the skill's example shows that level of detail, with `~~email` standing for the connected email tool:

```
- ~~email: Finance team requesting Q2 projections by Friday
```

That entry states who is asking, what they want and the deadline. From an item written this way, Aiko can judge on the spot whether to open the message.